Context editing is a context management strategy that Anthropic recommends in its guide "Building Effective AI Agents". It automatically clears stale tool calls and their results when an agent approaches its token limits, and it does so while keeping the conversation flow intact. The guide lists it among the strategies that successful hierarchical multi-agent implementations need.